**Why is my agent working from old code?**

A teammate pushed commits after I started a self-hosted Claude Managed Agents session with our repository attached. I expected the copy in the sandbox to stay in sync, but the agent's answers refer to the earlier version.

**Answer:** The copy doesn't sync by itself. A self-hosted Claude Managed Agents server doesn't refresh a session's clone, which is the copy of the repository placed in the sandbox when the session starts. To bring in your teammate's work, tell the agent to fetch newer commits, for example: "Fetch the latest commits before you continue." Give that instruction whenever the agent needs commits that were pushed after its last fetch.